A warehouse inventory assistant in Python occasionally dies with a `ValueError` during a long restocking session. The developer wrapped the body of the `update_stock` function in `try`/`except`, yet the crash continues and the function's log shows that it was never entered.

The assistant uses the beta tool runner of the Claude API's Python SDK, `client.beta.messages.tool_runner(...)` with `stream=True`, which calls tool functions and yields one stream per turn. When a tool's input cannot be parsed, the runner never calls the function. The `ValueError` surfaces while the per-turn stream is being iterated, so a handler inside the tool has nothing to catch. The handler belongs around the `for ... in runner` loop:

```python
try:
    for stream in runner:
        for event in stream:
            print(event.type)
except ValueError:
    ...  # start a new runner from a mirrored history
```

Recovery means creating a new runner from a copy of the conversation history kept during iteration.